**Three spellings for the case, one for each measurement**

Identifying an eval case and measuring it follow different naming rules in the `results.jsonl` rows that `/claude-api hillclimb` collects for a Claude-powered app. The identifier may appear as `prompt_id`, `id` or `case_id`, because the report's input adapter is forgiving there. Timing and count values get no such allowance. A latency of 12.4 seconds belongs under `latency_s`, two tool calls under `tool_calls`, and one web search under `web_searches`. These exact-name fields are known as perf keys.